# Briefing: SMS, variables and user templates in the Zoom plugin's Contact Center inventory

**What the inventory is.** Anthropic's knowledge-work-plugins repository on GitHub contains a Zoom plugin under `partner-built/zoom-plugin`. One of its reference files lists the endpoints of the Zoom Contact Center API, generated from the official Zoom API Hub OpenAPI document. The base URL is `https://api.zoom.us/v2`. Tags, the groupings of operations, differ in size: Users holds 22 operations, Teams 14, Variables 13, Skills 11 and SMS only 1.

**SMS.** The tag's sole operation is POST `/contact_center/sms`, which sends an SMS. Its operation ID is `contactCenterSMS`.

**Variables.** The 13 operations divide into three sets.

- Five concern variables. GET `/contact_center/variables` lists them (`variables`), POST creates one (`createVariable`), and `/contact_center/variables/{variableId}` is the path for reading, updating or deleting one.
- Five concern variable groups, which use the same pattern at `/contact_center/variables/groups` and `/contact_center/variables/groups/{variableGroupId}`.
- Three concern variable logs, which have a separate path. GET `/contact_center/variable_logs` lists them (`listVariableLogs`), and `/contact_center/variable_logs/{variableLogId}` takes GET to read a log (`getVariableLog`) or DELETE to delete it (`deleteVariableLog`). No create or update operation for variable logs is listed.

**User templates.** Five of the Users operations manage templates. GET `/contact_center/users/templates` lists them (`ListUserTemplates`) and POST creates one (`createAUserTemplate`). A single template is read, updated or deleted with GET, PATCH or DELETE on `/contact_center/users/templates/{templateId}`.

**Caution.** Scope names are defined per operation and are often granular, so the exact scopes should be checked on the API Hub operation page before implementation.